**I'm an admin with several managed MCP servers in Claude Desktop on third-party (3P). My understanding is that the file upload and download settings are all-or-nothing across our http servers. Have I got that right?**

You have. In Claude Desktop on third-party (3P), `mcpFileUploadsEnabled` turns on sending files and `mcpFileDownloadsEnabled` turns on saving them, and each setting applies at once to every http server in `managedMcpServers`, which lists your managed Model Context Protocol (MCP) servers. For that reason, Anthropic's December 16, 2026 changelog entry says that turning on either setting is only for setups where admins trust each of those servers. If one http server on your list isn't trusted, your setup doesn't meet that condition. Both settings are off by default.